**How to produce a PNG or SVG chart with the claude-tag-data-viz graphing skill**

The graphing skill in Anthropic's anthropics/claude-tag-plugins repository has Claude build static charts in matplotlib with a helper module called chartkit. The procedure runs as follows.

1. **Make chartkit importable.** Put the skill's `scripts/` directory on `sys.path`. The path must be absolute, because the working directory is the user's project. The example writes it as `/path/to/graphing/scripts`, and the real path replaces that placeholder.
2. **Set the theme and plot.** `ck.theme()` returns resolved colors, and the drawing is ordinary matplotlib using `c.accent`, `c.secondary` or `ck.palette(...)`.
3. **Frame the chart.** `finish(ax, title, subtitle, source)` adds a bold title aligned to the left, a muted subtitle, and a small caption recording provenance.
4. **Write the files.** `save(fig, stem, formats, dpi)` writes `stem.png`, `stem.svg`, or both, and returns their paths.

```python
import sys
sys.path.insert(0, "/path/to/graphing/scripts")
import chartkit as ck
import matplotlib.pyplot as plt

c = ck.theme()
fig, ax = plt.subplots(figsize=(10, 5))
# ...plain matplotlib against the data, using c.accent, c.secondary, ck.palette(...)
ck.finish(ax, title="What the chart shows", subtitle="scope or time range",
          source="source: where the data came from, date")
print(ck.save(fig, "out/report", formats=("png", "svg")))
```

Saving does not finish the job. The skill directs Claude to read the PNG back and examine it before handing it over. Labels have to be legible, nothing may overlap, the colors must be distinguishable, and the story of the data has to be visible. When any of these checks fails, Claude is to fix the script and re-render, repeating until the chart is right.